Finaloop is a plugin listed on the Claude marketplace, at claude.com/marketplace/plugins/plus-margins. Its listing describes the product as "Your business financial brain" and says that users can talk to every number in their business in real time. The URL slug is plus-margins, while the name shown on the listing is Finaloop. Both the tagline and the real-time claim come from the listing itself.